**My token's `iss` points to `sts.windows.net`, not `login.microsoftonline.com`. I assume Anthropic's key discovery can't handle that host and I need another JWKS setup?**

Discovery mode handles it. That `iss` means you have a v1.0 Microsoft Entra token, whose issuer is `https://sts.windows.net/<TENANT_ID>/` where a v2.0 token would carry `https://login.microsoftonline.com/<TENANT_ID>/v2.0`. Both URLs share one JWKS (the published set of signing keys), so the same discovery setting serves either.

The piece that must change for Workload Identity Federation with the Claude API is the URL on the federation issuer. Register it exactly as the token carries it, trailing slash included. The relevant issuer fields are:

```json
"issuer_url": "https://sts.windows.net/<TENANT_ID>/",
"jwks": { "type": "discovery" }
```